State-of-the-art performance on software engineering benchmarks was the result that Factory presented in a technical report, which Anthropic then referenced in its case study on the company. The system that achieved it runs partly on Claude and implements features or fixes from tickets in tools like Jira or Linear. Factory calls it the Code Droid.